Product building and production observability lead to different names on Anthropic's list of tracing partners. An all-in-one platform aimed at building successful products is PostHog. Observability at production grade, spanning AI and general use, is Pydantic Logfire. A developer can route OpenTelemetry traces of Claude Messages API requests, tool uses and Managed Agents sessions to whichever fits, using OTLP, the OpenTelemetry Protocol.